The maker of a homework-help app limits each tutoring agent to 50 cents. One morning a stopped job shows 53 cents, and he starts drafting a billing complaint.

This overshoot is expected and is not a billing error. Claude Managed Agents (beta, header `managed-agents-2026-04-01`) enforces a session budget between model requests and never in the middle of one. Ahead of each request, the platform looks at the consumed list cost, which is the session's spend at public list rates. When that total has reached the cap, every thread pauses before its next request. The request that pushed the total over was admitted while the session was still under the cap, so it runs to completion.

A paused session's `list_cost` thus lands at or slightly beyond `max_list_cost`. With a cap of `"50"`, a final `list_cost` of `"53"` is a normal result.